Explaining a drifted portfolio would otherwise mean an advisor writing the explanation from a blank page. In Anthropic's Claude for Financial Advisors plugin, a skill supplies the first draft, after flagging drift and concentrated positions relative to the client's target allocation. That skill, one of eight built around moments in an advisor's day, is Portfolio rebalance review.